CMEK attachment, meaning attaching a customer-managed encryption key, can be refused by Anthropic if either of two conditions is unmet. The Compliance API must already be on, and Anthropic must have approved the organization for Access Transparency, its record of human access by Anthropic personnel. Enterprise Frontier Safeguards and Enterprise Data Controls include the approval. Organizations with neither ask their Anthropic account representative. Being approved does not, by itself, turn Access Transparency on.